# Walkthrough: moving offices with a Claude Enterprise IP allowlist in place

An architecture studio is relocating, and its public IP addresses will change. Its Claude Enterprise organization uses IP allowlisting (beta): a single list of IP ranges that applies to everyone in the organization and is compared with the public IP address of each covered request.

**Before the move**

1. Pick who edits the list. In Claude Enterprise, owners and primary owners set it up in settings. The Admin API also allows changes from the studio's own systems.
2. Guard against lockout. Owners are blocked at unlisted addresses just as members are. The optional way back in prevents a lockout, and it opens the allowlist settings and nothing else.
3. Ask how the new proxy routes traffic. Claude in Chrome, Cowork, Remote Tools, and work across apps in the Office add-ins connect through `bridge.claudeusercontent.com`. If that host exits from a different address than `claude.ai` and `api.anthropic.com`, both addresses belong on the list.

**During moving week**

Staff will work from home Wi-Fi, phones on mobile data, and laptops off the VPN. All of these stay blocked until they connect through a listed network. The block concerns this organization only, so people can still sign in and use a personal account or another organization.

**Confirming the new office works**

Test with covered apps: Claude in a browser, the desktop and mobile apps, Claude Code with Claude account sign-in, Claude in Chrome, the Office add-ins, Cowork, and Remote Tools. Success in Claude Design, Claude in Slack, or Claude Academy proves nothing about the list, because it doesn't cover them. The same goes for opening an artifact that was shared outside the organization.